**I keep mixing up `capp_` and `apc_`. I assumed that the Python calls all take the Bundle first?**

Not all of them. In the Claude Tag API (beta, Claude Enterprise organizations only), a `capp_` ID identifies a Claude Tag Bundle, and an `apc_` ID identifies one credential in it. You get the `apc_` ID from `id` in the create response.

With the Python SDK, `create` and `list` take the Bundle ID positionally. `retrieve` puts the credential ID in that position and takes the Bundle ID as the `bundle_id` keyword:

```python
import anthropic

client = anthropic.Anthropic()

credentials = client.beta.organization.claude_tag.bundles.credentials.list(
    "capp_011CZkZjLP1cWxj5EtMmdgbq"
)

credential = client.beta.organization.claude_tag.bundles.credentials.retrieve(
    "apc_01SvpyRQK3nN6eH9uhRA7n1q",
    bundle_id="capp_011CZkZjLP1cWxj5EtMmdgbq",
)
```

Reading a single credential needs both IDs.